**Q: I already have an OpenShell gateway running on this Docker engine for something else. Do I have to shut it down before trying the openshell-policy quickstart's containerized one?**

You don't have to. The containerized gateway in the openshell-policy quickstart, from Anthropic's claude-quickstarts repository, can run beside another NVIDIA OpenShell gateway on the same Docker engine. It uses its own ports, its own compose project and its own sandbox label. The target that starts it, `make gateway-up`, puts it on 127.0.0.1:18670, which under Docker Desktop is the Linux VM's loopback, and registers it for the OpenShell CLI. You can then confirm the connection from the ops container with `scripts/ops openshell status`.